**Debugging a prompt on Fable 5.2: where did the reasoning go?**

*I'm tuning prompts and want to see how Fable 5.2 approached each one. I send adaptive thinking through the Claude API, yet the thinking text is blank. Does this model just not share it?*

It will give you a summary, but you have to ask. The `display` field inside `thinking` controls this, and its default is omitted on Fable 5/5.1/5.2, Mythos 5/5.1/5.2, Opus 4.7 and later, and Sonnet 5 and later. With that default, the thinking text comes back empty. Opt in like this:

```typescript
thinking: { type: "adaptive", display: "summarized" }
```

One timing detail matters if you compare prompts across models while streaming: on Claude Opus 5.6 and Claude Sonnet 5.6, a summary arrives only when its thinking block finishes, so nothing from it appears while that block is in progress.